`httpx.Timeout`, `httpx.Client`, and transports or limits from the `httpx` package do not work with version 1.0 or later of the `anthropic` Python SDK. Given to a Claude API client, such an object is either rejected or fails at request time, because the SDK is built on `httpx2`. Code that imports the HTTP library itself should alias the right package:

```python
import httpx2 as httpx
```